# Two-wave fan-out in a Claude orchestration mode (Python)

An orchestration mode is a session-level switch that a developer builds on the Claude API; it is not an API parameter. While it is on, the orchestrating model hands work to parallel subagents through a custom tool named `Workflow`. In Anthropic's Python example, which uses `claude-opus-5-6`, a subagent is a small nested agent loop with a bash tool and a `report_findings` tool, and the function `run_workflow` services each Workflow call.

That function runs two waves on a single thread pool. The first produces results, and the second produces a verdict for each result:

```python
with concurrent.futures.ThreadPoolExecutor(max_workers=MAX_CONCURRENT) as pool:
    results = list(pool.map(run_one, subtasks))
    verify_prompts = [
        verify_prompt_for(task, result) for task, result in zip(subtasks, results)
    ]
    verdicts = list(pool.map(run_one, verify_prompts))
```

Both waves go through `run_one`, which launches a subagent by way of the journal, a local JSON file of results keyed by the SHA-256 of each prompt:

```python
def run_one(prompt: str) -> str:
    try:
        return journaled(prompt, lambda: run_subagent(model, prompt))
    except Exception as error:
        return f"(subagent failed: {type(error).__name__}: {error})"
```

Because any exception becomes a string, one broken subagent leaves an error message in its slot while the run continues. When there are no usable subtasks at all, `run_workflow` returns an error message, delivered as a `tool_result` with `is_error` true.

`verify_prompt_for` builds an adversarial prompt. The verifier is told to try to REFUTE the result, to re-derive its claims with bash instead of trusting them, and to default to refuted if uncertain. It calls `report_findings` with the summary 'refuted: <why>' or 'confirmed: <why>' and cites the file:line or command output that settled the matter.

The text returned to the orchestrator places each result under `[agent N: task]` and its verdict under `[verify N]`, so that the two can be weighed together.